**Code review: a Python tool handler that stalls during workflow runs**

This handler serves a Claude Managed Agents (beta) session whose agent starts dynamic workflow runs, which divide work among many threads. `events` is the session's primary event stream, and `answer` is the application's own function.

```python
pending = []
for event in events:
    if event.type == "agent.custom_tool_use":
        pending.append(event)
    elif event.type == "session.status_idle":
        for call in pending:
            answer(call)
        pending.clear()
```

**Right stream.** Reading the primary thread's stream is correct. Custom tool calls, tool confirmations and sandbox tool calls on a self-hosted sandbox all appear there when a run's thread makes them. The event's `session_thread_id` identifies the thread, but the reply needs only the `tool_use_id` or `custom_tool_use_id`.

**Wrong trigger.** Queuing until an idle is the bug. A running run keeps the session `running`, and the `requires_action` idle comes only when no thread is working and one waits on the client. While other threads of the run are busy, no `session.status_idle` is sent and the queue sits unanswered. Act on each event as it arrives:

```python
TOOL_EVENTS = {"agent.tool_use", "agent.mcp_tool_use", "agent.custom_tool_use"}

for event in events:
    if event.type in TOOL_EVENTS:
        answer(event)  # replies if the call waits on this client
```

**Late replies.** Once the run finishes with a thread, or the run ends, any call from that thread still waiting is void. The server writes no result for it and can reject a later tool result with a 400, so `answer` should tolerate that response. It also shouldn't record a tool as executed because a confirmation returned 200: a confirmation that comes too late gets 200 as well.